An internal bot answers questions about a hotel chain's housekeeping procedures. One part-time developer maintains it. She wants long chats to stay manageable without writing any logic about when to shorten them or how to rewrite the history.

Compaction at a token threshold, in beta on the Claude API, fits a developer who wants the API to manage context inside ordinary requests. She adds one parameter that sets a trigger. When input tokens reach that trigger, the API compacts, meaning Claude summarizes the older turns on the server. She appends the response as usual, and the API drops what came before the compaction block.

The summary is written inside the request that reaches the threshold, so this kind cannot run in the background. If that becomes a problem, compaction on demand can. It is also in beta and is the recommended kind wherever it is available.